Era Context, the Claude marketplace plugin for managing personal finances, has three tools in its accounts and connections groups:

```
accounts__check_account_balance
accounts__list_financial_accounts
connections__connect_bank_account
```

The first two carry the accounts prefix and are named for checking an account balance and listing financial accounts. The third is the only tool with the connections prefix, and it is named for connecting a bank account.